**Q: I edited the KMS details on our Anthropic external key. `terraform plan` happily showed an update, then the apply failed. What happened?**

The likely cause is that a workspace already uses the key. With the Anthropic Terraform provider's `anthropic_external_key` resource, `provider_config` (the KMS provider identity and auth coordinates) can be changed only while no workspace, active or archived, has the key as its `external_key_id`. After that point the plan still shows an update, but the API refuses it and the apply fails.

Two special cases apply. A Google Cloud key's provider and `key_name` can never be changed. On Claude Platform on AWS (`platform = "aws"`), a change to `provider_config` replaces the key instead of updating it.